**Q: New admin here. People keep mentioning "project tags" for Claude Enterprise cost reports. What are they, and where do they come from?**

A project tag is a label that your organization attaches to a claude.ai project. It has two parts: a tag key, which names the kind of label, and a value. With the key `cost_code`, a project might carry the value `CC-4410`. You can set tags on projects in claude.ai itself or through the Admin API. Once your projects are tagged, the Usage and Cost Analytics API can group a Claude Enterprise organization's usage and cost by those values. That reporting feature is in beta, with the header `analytics-usage-cost-2026-08-24`.